Sosa Governor, a governance plugin for Claude Code, performs four functions according to its Claude marketplace listing. It classifies MCP (Model Context Protocol) tool calls by impact level. It enforces approval gates for high-impact actions. It also tracks token budgets and maintains audit logs. The listing groups these functions under SOSA governance, where SOSA stands for Supervised, Orchestrated, Secured, Agents.